**Decision guide: preparing and referencing files in the Anthropic Rust SDK**

Using the Files API from Rust involves two independent choices. The first concerns where the data is now, and the second concerns what kind of file it is.

*Where is the data?* An `anthropic::Upload` is the value that describes a file to be uploaded, and it has a constructor for each case.

| The data is | Constructor |
|---|---|
| on disk | `Upload::from_path("report.pdf").await?` |
| already in memory | `Upload::from_bytes(bytes, "report.pdf")` |

The in-memory form takes a filename alongside the bytes. Both forms are followed by the same `content_type()` call, for example `.content_type("application/pdf")` for a PDF. Either result is passed to `client.files().upload(upload).await?`, which returns a file object with an `id`.

*What kind of file is it?* After the upload, a message refers to the file through a content block built from that ID.

| The file is | Block |
|---|---|
| a document such as a PDF | `DocumentBlockParam::from_file_id(&file.id)` |
| an image | `ImageBlockParam::from_file_id` |

For the document case, import the block types with `use anthropic::types::messages::{ContentBlockParam, DocumentBlockParam};`.

Consider a service that has just generated a PDF and still holds the bytes. It picks `Upload::from_bytes`, skipping the step of writing a file to disk, and it references the result with `DocumentBlockParam`. A command-line tool handed the path of a picture picks the opposite row in both tables: `Upload::from_path`, then `ImageBlockParam::from_file_id`.